**Parallel Execution Pattern (plugin-dev, command-development skill)**

The Parallel Execution Pattern is a design for Claude Code slash commands in which one command coordinates multiple simultaneous operations. It appears in the advanced-workflows reference of the command-development skill, part of the plugin-dev plugin in Anthropic's claude-plugins-official repository. The template command starts four validations at once: code quality checks, security scanning, a dependency audit and performance profiling. It polls each process to report progress, then gives a summary and the collated results from all checks. Its frontmatter allows Bash and Read:

```markdown
---
description: Run comprehensive validation
allowed-tools: Bash(*), Read
---
```